Three requests reach a finance director in one morning. The CEO wants a profit and loss statement set against the previous period, the board wants to know what drove the changes, and internal audit needs samples and workpapers for control testing.

Anthropic's Finance & Accounting plugin, designed primarily for Cowork and also working in Claude Code, assigns a command to each. `/income-statement` produces the P&L with period-over-period comparison and variance analysis. `/variance-analysis` decomposes variances into drivers, with narrative explanations and waterfall analysis, which suits the board's question about causes. `/sox-testing` handles SOX compliance testing by generating sample selections, testing workpapers and control assessments. The plugin does not give financial, tax or audit advice, and its README calls for review by qualified financial professionals before outputs enter reporting, regulatory filings or audit documentation.